More access and more trust let Claude take on more complex work, and more complex work produces more impact. That two-step relationship is an observation drawn from the deployments Anthropic sees, and it ties a firm's results to what the firm has extended to Claude. Anthropic sets it out in "The AI Investment Firm", its guide for investment firms.